**Questions and Answers: What the Vapi Plugin's Skills Cover**

*What is the Vapi plugin, and where is it listed?*
It is a plugin in the Claude marketplace, found at claude.com/marketplace/plugins/vapi. With it, a user can work on Vapi voice AI agents from Claude: building them, testing them and managing them.

*Is it only a connector?*
No. The package is the Vapi connector together with skills, the part of the plugin that tells Claude how to act.

*Which topics do the skills address?*
Nine are named: assistants, prompts, tools, calls, squads, phone numbers, webhooks, structured outputs and simulations.

*What do the skills say about a call that uses the API directly?*
They tell Claude to treat it as a call through the Vapi connector is treated. According to the plugin's listing, connector calls need the user's approval and begin by stating that an AI assistant is calling on the user's behalf, and the skills instruct Claude to do likewise for direct API calls.

*What if a call is recorded?*
The skills include an instruction for that case as well: Claude is told to inform people when a call is being recorded.